Version control and humans in the loop were the two areas that Eric Liu named for a lot more building, while the page and the database would stay as the product's primitives, its basic building blocks. The product in question is Notion, where Liu is a product manager. He laid out the plan in Anthropic's Q&A on Claude Managed Agents, answering a question about the following six months.